Snowflake and Databricks are both described as control planes in Anthropic's set of partners for Claude OpenTelemetry tracing. Databricks is a unified AI control plane for observability and evaluation, while Snowflake is an agentic control plane with built-in observability and governance. Either one can accept traces from the Claude API and the Anthropic SDK, where a trace is the full record of one request and a span is one step within it.